**Parallelizable tool calls in Claude**

Tool calls are parallelizable when none of them depends on another. The Claude Academy course "Claude with Amazon Bedrock" illustrates this with a date tool named `add_duration` and the prompt "What is March 12th, 2025 + 50 days? Also, what is March 12th, 2025 + 100 days?" Claude could answer with one assistant message holding two tool use parts (individual tool requests), one for each calculation. Some versions of Claude often make the two calls sequentially anyway.